**A `Workspace not trusted` error from a script**

Scripts that launch or restart Claude Code background sessions can exit with `Workspace not trusted` when trust for the session's directory hasn't been accepted. A script can't display the workspace trust dialog, so the command fails there; run from a terminal in the same directory, it shows the dialog for you to accept. This up-front trust check dates from Claude Code v2.1.281, which added it to the session-restart commands and to `claude --bg`. Background sessions are part of agent view, currently in research preview.